Saving a telemetry ID, installing other tools, and writing config, skills, tests or reports are the steps that one testing plugin in the Claude plugin marketplace says it will ask about before carrying out. The claim comes from the listing for E2e, which states that the plugin "Asks before saving a telemetry ID, installing other tools or writing config, skills, tests or reports."